ZDR, short for zero data retention, is one of the data handling statuses given for Claude Managed Agents, and its value there is "Not eligible". The status carries an exception, which is self-hosted Managed Agents under Legacy ZDR. Managed Agents, in beta on the Claude API and Claude Platform on AWS, treats sessions as stateful resources whose transcripts persist until you delete them.